**Does my MCP server learn about extra working directories?**

*I build an MCP server that relies on roots. My understanding was that Claude Code leaves a session's additional working directories out of the roots it reports. Still true? And would I hear about it if they changed mid-session?*

That understanding is out of date. Claude Code 2.1.203, released July 7, 2026, added the session's additional working directories to the MCP `roots/list` result. It also began sending `notifications/roots/list_changed` whenever that set of directories changes, so your server does get a signal during the session. With users on 2.1.203 or later, handle that notification and call `roots/list` again to get the current set of directories.